# How the Long-Horizon Coding Agent Demo turns an issue into an application

The Long-Horizon Coding Agent Demo, kept in the GitHub repository anthropics/riv2025-long-horizon-coding-agent-demo, is an autonomous agent system that builds full-stack applications from GitHub issues. It relies on two components: AWS Bedrock AgentCore, which the workflows invoke to run the agent, and the Claude Agent SDK. The repository is archived and no longer maintained.

People decide what the system works on. A user opens a GitHub issue containing a feature request, and other users vote on it with reactions to set its priority. An authorized user then approves the issue, also by adding a reaction. The link between these decisions and the automation is the issue poller, which runs every 5 minutes, detects approved issues and sorts them by votes.

Automation takes over from there. The agent builder workflow first acquires a lock and then invokes AWS Bedrock AgentCore. The Bedrock entrypoint clones the repository and starts the Claude agent. The agent builds the requested feature by following the build plan, the project specification that tells it what to build, and it takes screenshots and runs tests as it works.

Progress is recorded in Git, as commits pushed to the `agent-runtime` branch. When the work is finished, the `agent-complete` label is added to the issue. A final workflow, the deploy preview workflow, builds the application and deploys it to CloudFront.